Expanding product features and delivering additional services that enhance platform functionality and user experience is, according to Anthropic, in its own and its users' legitimate interests. That interest is one of two legal bases for using data from study, survey, and interview participants to run optional services and features. The other is consent, which applies where it was requested at the point of collection. The Supplemental Anthropic Interviewer Privacy Policy calls this data Study Participation Data.